The seed data function requested in the Canopy build plan (`prompts/canopy/BUILD_PLAN.md` in Anthropic's archived riv2025-long-horizon-coding-agent-demo repository) is a function the coding agent is told to create so that the Canopy project management app has sample content. It should generate 1-2 sample projects, 3-5 users for the assignee dropdown, 10-15 issues per project with varied attributes, and 2-3 sprints (past, current, future). It should also produce several labels and components, some epics with linked child issues, and activity log entries. The plan says this helps during development and for demos.